**Do Managed Agents sessions get around my token rate limits?**

*I heard Claude Managed Agents has its own limits, so I assumed work inside a session wouldn't count against our usual token allowance.*

It still counts, because two kinds of limit apply. The Claude Managed Agents (beta) endpoints have per-organization limits on requests per minute (RPM), and these are separate from your Messages API token limits. They govern API calls such as creating an agent or listing sessions. Model inference inside a session is different: it draws from your organization's standard ITPM and OTPM limits (input and output tokens per minute). When planning capacity, check both the RPM limits for your endpoint calls and the token limits for the model's work.